How long should downloads be kept? A developer at a kayak-tour operator is adding an on-disk cache to a tool that fetches blocks of hashes from Anthropic's Access Transparency log, and she has penciled in one hour for everything.

A single lifetime does not fit the transparency log (beta, Compliance API), because its blocks, called tiles, come in two kinds with different headers:

- Full tiles never change: `Cache-Control: private, max-age=604800, immutable`
- Partial tiles are superseded as the tree grows: `Cache-Control: private, no-store`

A one-hour rule would refetch full tiles whose content cannot differ, and it would hold on to partial tiles that should not be stored. The better design honors the `Cache-Control` header on each response. A partial tile is also recognizable from its path, which carries the `.p/{width}` suffix.